Greptile, which builds AI agents that review pull requests, treats code review as an investigation rather than a checklist. Co-founder and CEO Daksh Gupta stated the goal in Anthropic's case study: "We wanted to build a system where Greptile could be truly multi-hop and autonomous—where every step reveals new information, and the next step can be based on that information instead of following a rigid flowchart." Multi-hop here means that the reviewer moves through several steps, each chosen according to what the previous one found.